Every time a standard operating procedure changed, the workflow built around it broke, and the brittleness compounded as the firm grew quickly. The cause was a design with one dedicated agentic workflow per task: seller lists, buyer lists, confidential investment memorandums and others. Problems that fell outside the predefined instructions were handled very poorly by the models, according to CEO Ori Eldarov. This was the situation at the investment bank OffDeal in the period before it moved to the Claude Agent SDK, as Anthropic's case study recounts.